**I'm sketching our agent's architecture. Do Agent Skills sit in the same place as MCP servers?**

They share one box and then diverge. The agent configuration holds three things: the core system prompt, the equipped Skills (for example `bigquery`, `docx`, `pdf` or `xlsx`) and the equipped MCP servers. From there, the equipped MCP servers connect outward to remote MCP servers elsewhere on the internet.

Skills point the other way, toward the agent's own computer. The contents of each Skill directory live in the file system of the agent's virtual machine, at paths such as `skills/pdf/` or `skills/bigquery/`. That virtual machine provides Bash, Python and Node.js. In your sketch, draw MCP as a link to remote services and Skill content as local files on the virtual machine.